A school-bus routing assistant built on the Claude API carries plenty of dead weight: pages of road-closure sites, tool definitions it seldom calls, and lookups from routes it finished an hour earlier. None of that shapes the next answer, yet all of it is billed as input.

Claude Platform attacks this waste from two sides. Input trimming keeps unneeded content from entering a request, through dynamic filtering in the web fetch tool, image resizing, tool search with deferred loading, and programmatic tool calling. Context lifecycle management removes history that has stopped being useful: context editing clears stale tool results, and automatic compaction stops long loops from carrying their whole history forward.

Cutting such tokens rarely hurts output quality. Savings are less certain, since not every lever lowered cost in Anthropic's measurements, so the developer should judge each one by its net effect.